**An automatic control shows `failed`. Can I tell from the Compliance API's Security posture response whether there's an attestation behind it that my SIEM missed?**

Not if the response leaves that attestation out. For such an attestation on an automatic control, the endpoint gives either no sign at all or only the `status` `failed`, and that looks like the status the automatic check itself gives. The daily check, which compares your stored Activity Feed attestation activities with the endpoint's current results, therefore cannot find that the activity is missing from your store. This is a limit of the check.